`API_FORCE_IDLE_TIMEOUT`, when left unset, lets the provider decide whether Claude Code's body idle timeout applies. That timeout aborts a streaming model response after 5 minutes with no bytes arriving. With the variable unset, it is active on every provider apart from three: the direct Anthropic API, Claude Platform on AWS, and Amazon Bedrock when `CLAUDE_ENABLE_BYTE_WATCHDOG_BEDROCK=1` is set.